The old Compose directory of a self-hosted Claude Managed Agents deployment keeps control of the stack after an upgrade, because it and the new archive's `compose` directory manage the same one. The following command deletes your database whether you run it in the old directory or the new one:

```bash
docker compose down -v
```

The `-v` option is what causes the deletion.